"Ready for buyer review" is a bid status in the supplier-quote-request skill of the Claude for Manufacturing plugin. It is derived and is never a checklist item of its own. Four prerequisites are judged separately for each bid, each with its evidence:

1. Cost comparable: priced per unit at the quantity break, currency stated, tooling and minimum order quantity (MOQ) known or flagged.
2. Supplier approved for this process, or its requalification named.
3. Delivery evidenced: a lead time that meets the first article date.
4. Technical and quality terms accepted: every mandated clause and the spec accepted as written.